**Q: A proposal in the claude-quickstarts `openshell-policy/` demo is pending as `unenforced_rule`. The host looks harmless, so can't I just approve it?**

Don't approve it as written. A rule stays pending with `unenforced_rule`, or with `unproven` and `without enforced inspection`, when it names a `protocol` without `enforcement: enforce`, or sets `tls: skip` or `allowed_ips`. Approving it means the OpenShell sandbox no longer proves inside the ceiling, the demo's signed policy boundary, and the sandbox then gets no worker at the session's next work item. Instead, reject it with `openshell rule reject` and give a reason, so that the agent proposes the rule again with `enforcement: enforce`.